**First week with Claude Managed Agents here. I want my agent to have only part of the built-in toolset. What's the usual way to trim it?**

Turn everything on by default, then switch off what you don't want. The built-in toolset is the `agent_toolset_20260401` entry in the `tools` array of `POST /v1/agents` (beta header `managed-agents-2026-04-01`). Set `"enabled": true` in its `default_config`, and list each unwanted tool in `configs` with `"enabled": false`:

```json
{
  "type": "agent_toolset_20260401",
  "default_config": { "enabled": true, "permission_policy": { "type": "auto" } },
  "configs": [
    { "name": "bash", "enabled": false },
    { "name": "web_fetch", "enabled": false },
    { "name": "web_search", "enabled": false }
  ]
}
```

The three listed tools are off, and the rest of the toolset keeps the enabled default. Leave `web_fetch` and `web_search` off unless the job as described needs the web.